To tell Amazon Bedrock which Managed Agents agent to return, you place that agent's unique identifier at the end of the request path. In a shell command, an environment variable can supply the value, as in this URL:

```
https://bedrock.$AWS_REGION.amazonaws.com/anthropic/v1/agents/$AGENT_ID
```

Here `$AGENT_ID` fills a string-typed slot in the path of the beta Get Agent (Amazon Bedrock) endpoint of the Claude API. That slot is the path parameter called `agent_id`.